**Q: Mac Disk Cleaner for Claude is just one component that does cleanup, right?**

No, it has two. The Claude marketplace listing for Mac Disk Cleaner names them under the heading "What's included": one is called `disk-explorer` and the other is `mac-cleanup`. Both names are written in lowercase with a hyphen.

Mac Disk Cleaner is the plugin as a whole, and its stated purpose is to free up disk space on a Mac by clearing caches, finding large files, and getting smart storage recommendations. If you are checking what comes with it, `disk-explorer` and `mac-cleanup` are the two names to look for on its page, claude.com/marketplace/plugins/mac-disk-cleaner.